**Twenty-four tools under four prefixes**

Twenty-four tools, sorted by the first word of their names, fall into four groups: twelve start with `get_`, six with `list_`, four with `start_` and two with `profile_`. Names such as `get_org_users`, `list_filebox`, `start_distinct_values_by_alias` and `profile_categorical_fields` show the pattern. This is the tool list published for Datarails FinanceOS, the connector on Claude's plugin marketplace for querying a company's consolidated finance data.